# Annotated listing: Claude Opus 5.6 with two toolsets in Python

The listing hands `claude-opus-5-6` a browser and a desktop in a single request, using the beta toolset classes in Anthropic's Python SDK. `MyBrowser` and `MyDesktop` are your own driver classes. `backend`, `display`, `url_policy`, `confirm`, and the SDK `client` are objects you have already created.

```python
with (
    MyBrowser(backend, url_policy=url_policy) as browser,   # (1)
    MyDesktop(display, confirm=confirm) as desktop,
):
    runner = client.beta.messages.tool_runner(
        model="claude-opus-5-6",
        max_tokens=1024,
        tools=[browser, desktop],                           # (2)
        messages=[
            {
                "role": "user",
                "content": "Copy the heading on example.com into the open text editor.",
            }
        ],
        stream=True,
        run_tools_eagerly=True,                             # (3)
    )
    for stream in runner:                                   # (4)
        print(stream.get_final_message())
```

1. A single `with` statement opens both instances. The browser gets the URL policy, and the desktop gets the approval callable.
2. Both instances go into `tools`, because the task starts on a webpage and ends in a desktop application. Every call carries a `toolset_name` of `browser` or `computer`, and the tool runner, the SDK helper that runs the agentic loop, forwards the call to the instance with that name.
3. With `run_tools_eagerly=True`, a call can begin before the response ends.
4. Each pass of the loop yields a stream, and `get_final_message()` returns that response.

Failure handling doesn't appear in the code, since the runner does it. After a call fails, the runner skips only the later calls in that turn that belong to the same toolset. A failed computer call leaves the turn's browser calls in place. A loop you write yourself has to track failures per toolset in each turn and answer each skipped call with that toolset's own text.

This listing is synchronous. For async Python, the classes are `BetaAsyncAbstractBrowserToolset20260801` for the browser and `BetaAsyncAbstractComputerToolset20260801` for the computer.